**I keep seeing "Admin API" mentioned next to the Messages API. What's it for, in plain terms? I'm new to Claude Platform.**

The Admin API is for running your organization from code. Anthropic released it on November 21, 2024 so that users could programmatically manage their organization's resources, whereas the Messages API is where you send prompts to Claude.

One later change matters if you write automation. From January 7, 2027, API keys by default could no longer perform sensitive actions, such as inviting members, in a Claude Console organization, and an access token is the credential to use instead. On that date the Admin API also gained the ability to manage admins in most Claude Console organizations.